The Intermediate tier in the Zoom plugin's Team Chat samples reference (part of Anthropic's knowledge-work-plugins repository) holds six of the 10 official Zoom samples. zoom-chatbot-claude-sample is listed as best for the LLM integration pattern, and unsplash-chatbot for API integration plus a database. zoom-cohere-chatbot-sample covers Cohere LLM integration, while zoom-cerebras-chatbot-sample covers Cerebras LLM integration. zoom-team-chat-shortcut-sample is best for shortcuts and UI elements, and rivet-javascript-sample for Rivet SDK usage.